**Uploading generated text without a file on disk**

Sometimes a Ruby script builds its text at runtime, such as meeting notes joined from several lines, and wants it stored with the Claude Files API. The content can be uploaded straight from the variable, given a name and a media type:

```ruby
content = ["Agenda", "Budget review", "Next steps"].join("\n")

part = Anthropic::FilePart.new(content, filename: "notes.txt", content_type: "text/plain")
file = client.files.upload(file: part)
```

The class carrying the text, name and type together is `Anthropic::FilePart`. `client.files` requires version 1.64.0 or newer of the Anthropic Ruby SDK and uses no beta header.